**Q: What's the long ID for Anthropic's Excel Skill? My own Agent Skill has a `skill_01...` ID, so I figured the built-in one does too.**

In a Messages API `container`, the Excel Skill is referenced by the short `skill_id` `xlsx` with `"type": "anthropic"`. The `skill_01...` form goes with `"type": "custom"`, for Skills you uploaded. One `skills` list can hold both kinds. This Python request pairs Excel with a custom DCF analysis Skill to build a financial model:

```python
response = client.messages.create(
    model="claude-opus-5-6",
    max_tokens=4096,
    container={
        "skills": [
            {"type": "anthropic", "skill_id": "xlsx", "version": "latest"},
            {"type": "custom", "skill_id": "skill_01AbCdEfGhIjKlMnOpQrStUv", "version": "latest"},
        ]
    },
    messages=[{"role": "user", "content": "Build a DCF valuation model for a SaaS company"}],
    tools=[{"type": "code_execution_20250825", "name": "code_execution"}],
)
```

Keep the `tools` line, because both Skill types require code execution.